`/demand-draft`, a skill in Anthropic's litigation-legal plugin, tags each citation in a demand letter draft by origin and says that citations tagged `verify` carry higher fabrication risk than tool-retrieved ones. Those are the citations marked `[web search — verify]` or `[model knowledge — verify]`, and they should be checked first. The skill forbids stripping or collapsing the tags, describing them as the signer's fastest signal about which citations to verify before the letter goes out.